A parcel-tracking company's backend records a "handle_inquiry" step for every customer question and calls Claude within that step. In the trace viewer, the Claude records float on their own instead of sitting beneath the inquiry that caused them.

Those records are OpenTelemetry spans, and the first thing to check is whether a context manager is registered. With the Anthropic TypeScript SDK, the context manager is what lets SDK spans nest under the application's own spans. It is a separate registration from the tracer provider. The class is `AsyncLocalStorageContextManager` from `@opentelemetry/context-async-hooks`, and it is installed through the `context` object from `@opentelemetry/api`:

```typescript
import { context } from "@opentelemetry/api";
import { AsyncLocalStorageContextManager } from "@opentelemetry/context-async-hooks";

context.setGlobalContextManager(new AsyncLocalStorageContextManager());
```

The line belongs in the tracing setup beside `trace.setGlobalTracerProvider(provider)`. With it in place, an SDK call made from inside the "handle_inquiry" span appears as that span's child.